A subscription-box shop gives its support agent a custom tool that cancels orders, with a staff member approving or rejecting paused calls. The project's lockfile pins an SDK release from a while back, and the developer is about to hand tool execution over to the SDK.

The feature in question is the Claude Managed Agents session tool runner, created in TypeScript with `client.beta.sessions.events.toolRunner`. It runs allowed custom tool calls, sends their results and reconnects. It should be used with the latest version of `@anthropic-ai/sdk`, because an older runner can run a custom tool call that was denied. On an outdated version, a staff member's rejection, sent as a `user.tool_confirmation` event with `result: "deny"`, might not keep the cancellation from executing. The developer updates `@anthropic-ai/sdk` to the latest release before adopting the runner.